**Two places where old material hides in a Claude request**

Outdated material can sit in the words sent to Claude or in the settings sent alongside them, and a cost search needs both cleaned. For the settings, verify each request parameter against what the Claude API currently supports. For the words, run the `prompt-audit` procedure. Doing only one leaves the other free to distort later model and effort comparisons. Together, these two checks make up the audit step of a cost-reduction search.